The agent configuration in Claude Managed Agents (beta) has nine fields, and two of them are required: `name`, a human-readable name, and `model`, the Claude model that powers the agent. The remaining seven are `system` for the system prompt, `tools`, `mcp_servers`, `skills`, `multiagent` for handing work to other agents, `description` for stating what the agent does, and `metadata` for arbitrary key-value pairs used in your own tracking.